**I've automated workflows for years, and most of them are part rules, part judgment. How does Anthropic's FDE team decide on an agent for something mixed like that?**

Anthropic's forward deployed engineering (FDE) team judges such a process step by step, because most real processes use a mix of solution types. Its example is a claim review, which usually has deterministic steps, a few judgment calls, and a lot of fetching and formatting in between. Where deterministic rules are enough, the team recommends writing code. It also warns of a common failure: building an agent for work that turns out to be fully deterministic once someone writes the rules down.